A hospital-training company has hired Priya, a contract C++ developer, to add live video classes to its Windows desktop program. She has a folder of guides in front of her and wants to know two things: which release they describe, and which one to open first.

The video-sdk/windows skill in the partner-built Zoom plugin, kept in Anthropic's knowledge-work-plugins GitHub repository, answers both. It is based on Zoom Video SDK for Windows v2.x. It calls its SDK Architecture Pattern document (`concepts/sdk-architecture-pattern.md`) "your key to unlocking the entire SDK" and says to read it first. That document describes a universal 3-step pattern meant for any feature: get a singleton (the SDK, helpers, session or users), implement a delegate that holds the event callbacks, then subscribe and use. Priya starts there and moves to the feature-specific examples afterward.